**I'm already setting per-member options in `configs` for the Claude API's computer use toolset, so I figured the caching marker goes there too. Right place?**

Wrong place. A member's `configs` entry doesn't accept `cache_control`, and that applies to both the computer use toolset and the browser use toolset.

The reason is how these toolsets load: all of their members arrive together as a single definition, so they aren't cached member by member. Put `"cache_control": {"type": "ephemeral"}` on the toolset entry itself, and the prompt cache breakpoint lands after the toolset's definition.